The Zoom Apps SDK is the one to use when an app runs inside Zoom client contexts. The Zoom Meeting SDK serves a different case: embedding Zoom meeting UI into one's own website or app. This distinction comes from the SDK Selection Guardrail, step 8 of the Zoom Apps SDK preflight runbook in the partner-built Zoom plugin (anthropics/knowledge-work-plugins). The guardrail adds that someone debugging "missing Zoom Apps APIs" in a standalone browser page is likely in the wrong SDK or runtime.